Someone who prefers a Sonnet model for an autonomous agent has four IDs to consider: `claude-sonnet-4-6`, `claude-sonnet-5`, `claude-sonnet-5-5` and `claude-sonnet-5-6`. For Opus there are seven: `claude-opus-4-5-20251101`, `claude-opus-4-6`, `claude-opus-4-7`, `claude-opus-4-8`, `claude-opus-5`, `claude-opus-5-5` and `claude-opus-5-6`. These eleven are the Sonnet and Opus entries among the models supported by Claude Managed Agents, Anthropic's beta agent harness on managed infrastructure.